**Slash-command typos in Claude Code 2.1.236**

Slash commands in Claude Code, meaning commands typed with a leading slash such as `/model` or `/usage`, changed their Enter behavior in version 2.1.236. Pressing Enter on a typo, or on a command that is unavailable in the current session, now reports the problem instead of running the closest fuzzy match. Prefixes and aliases still run.